**Do downloaded files and screenshots get the same treatment?**

*When Claude's browser agent downloads a PDF and then takes a screenshot, does Anthropic receive both?*

Only the screenshot, once you return it. With the browser use tool (`browser_toolset_20260801`), the browser session, downloads and uploaded files remain in your environment. Whatever you send back in tool results is different: screenshots, page text and tab state become part of your API request content. That content is kept under the standard retention policy, or under your zero data retention (ZDR) arrangement if you have one. The tool is ZDR eligible, with restrictions that apply to Covered Models. If the PDF is visible in a screenshot you return, that image is request content even though the file itself stayed local.